A QA engineer, Fatima, wants to volunteer on an open-source Model Context Protocol (MCP) project. She has no interest in building interface components. She would rather write the fixtures and checks that catch a browser tool and its command-line sibling drifting apart.

The testing apparatus of MCP Inspector V2 matches her skills. It consists of shared test harnesses, fixtures and integration tests across all Inspector surfaces: Inspector Core (the shared-code layer with common MCP and protocol interfaces), the Web Inspector UI, the CLI Inspector and the TUI (terminal UI) Inspector. The Inspector V2 Working Group charter adopted on 2026-04-11 listed this work item with the status Planning and the WG Leads as owners. Fatima can raise her offer in `#inspector-v2-wg` on the MCP Discord or in GitHub Discussions in `modelcontextprotocol/inspector`.